**Prompt caching: ZDR eligible? HIPAA?**

Both apply. Prompt caching on Claude Platform, the feature that reuses already-processed prompt prefixes, is eligible for zero data retention (ZDR) and eligible for HIPAA readiness. The applicable endpoint is `/v1/messages`.

The ZDR eligibility carries one condition: restrictions apply to Covered Models, so check whether the model you call falls into that group. ZDR eligibility extends to both ways of enabling the feature. Those are automatic caching, where a single `cache_control` field sits at the top level of the request, and explicit cache breakpoints, where `cache_control` sits on individual content blocks.